"What exactly did you change to get that number?" The CFO asks it at every review, and Wen, a junior analyst at a publishing house, usually has a nicely written narrative but no precise record to point to.

When Claude runs the forecast scenarios, one clause in Wen's prompt produces that record:

```
For each scenario list the assumptions you changed and by how much
```

Claude responds with an assumptions log for the base, upside and downside cases, and that log is the audit trail leadership asks for first. It does a different job from the one-page memo Wen requests in the same prompt. The memo explains the why: what drives the difference between the scenarios. The log shows the what: which assumptions moved and the size of each move. Wen brings both to the review.